# Status code reference: failures while walking a local session transcript

The Compliance API lets Claude Enterprise organizations read transcripts of local sessions, meaning sessions that run on a user's machine, such as Claude Code in a terminal. Coverage of some products is in beta. Transcripts come from `GET /v1/compliance/apps/sessions/local/{session_id}/messages`, one page at a time. Each response carries a `next_page` cursor that the client sends back as `page`, and the run of requests from first page to last is called a walk.

| Response | Cause | Action |
| --- | --- | --- |
| 400, expired cursor | More than 24 hours passed since the walk's first page | Start over without `page` |
| 400, invalid cursor | The cursor was issued for another session or another `order` | Start a walk for the session and order you want |
| 503 | The API could not read a session's tags | Retry with backoff |
| 200, fewer than `limit` messages | Possibly the response size limit | Continue unless `next_page` is `null` |

**Expiry.** The 24-hour clock runs from the first page, so fetching later pages does not buy more time. A restarted walk reflects the retention boundary as it stands at the restart.

**Binding.** Messages arrive oldest first, and `order=desc` reverses them. Switching direction midway requires a fresh walk, since a cursor belongs to exactly one session and one sort order.

**Tags.** The list, retrieve, and messages endpoints for local sessions all return a `tags` object. One session with unreadable tags fails the whole request instead of producing a partial result.

**Short pages.** The last row is a success that is easy to misread. `limit` defaults to 100 and tops out at 1,000, but a page may hold fewer messages at any point in the transcript.